The `agent.thinking` event belongs to the session events of Claude Managed Agents. A session emits it to report thinking, the work Claude does on a problem before giving an answer. The event has no text, so it tells an application that thinking is happening without revealing any of the reasoning or a summary of it. Thinking is always on in Managed Agents, and this event is how a session reports it.